`cma-sandboxes` is a Helm chart for self-hosted Claude Managed Agents. Like the Docker Compose stack, it starts the worker for each session in a separate container or pod. A worker is the program that runs an agent's shell and file tools, and it does not isolate the `bash` shell that it gives the agent. The per-session container or pod is what supplies that isolation. Workers started by hand, outside these two setups, should run in a disposable container or VM holding nothing you need to protect.